**Q: Subagent called as a tool returns garbage or nothing. How does single-agent-loop-kit handle it?**

In code, before the main agent sees it. Step 4 of the skill in Anthropic's single-agent-loop-kit has the wrapper tool validate the subagent's reply against the response schema, `templates/subagent_response.schema.json`: every field present, the right types, no extras. The two bad cases are treated differently. An empty reply is an error. A reply that does not fit the schema but does say something is passed on marked low confidence, with a caveat that it was not checked. In neither case should a malformed or empty result be passed along as if it were an answer.